Programmatic tool calling (PTC) on the Claude API has Claude write a script that calls tools from the code execution container, an Anthropic-hosted sandbox. Each tool call inside the script follows three steps. The container pauses. The call is executed, either client-side (by the developer's application) or server-side (on Anthropic infrastructure). The result then returns to the running code, and it does not go to Claude's context.